**`name` and `id` in `anthropic_rbac_group`**

`name` and `id` are two read-only string attributes of the `anthropic_rbac_group` data source in the Anthropic Terraform provider, which is in public beta. The `name` attribute holds the name of the RBAC (role-based access control) Group, and uniqueness is not enforced for it. The `id` attribute holds the ID of the RBAC Group. In the schema they are described as follows:

```
`id` (String) ID of the RBAC Group.
`name` (String) Name of the RBAC Group. Not uniqueness-enforced.
```